Claude Models on Google Cloud (Anthropic managed) bills its usage through Google Cloud Marketplace. The charges show up on your Google Cloud bill, and Anthropic doesn't send a separate invoice. Usage during setup is billed as well, so a first test request from Python and any Claude Code prompts you send through the project both count.